**Helper accessors on IZoomVideoSDK**

In the Zoom Video SDK for Windows, an application reaches most features through helper objects, each obtained from an accessor method on the main C++ interface, `IZoomVideoSDK`. The Windows API reference in the Zoom plugin (part of the `anthropics/knowledge-work-plugins` repository) sorts these accessors into feature helpers and settings.

Seven accessors cover core features. Microphone and speaker control comes from `getAudioHelper()`, camera control from `getVideoHelper()`, and user management from `getUserHelper()`. Screen sharing belongs to `getShareHelper()`, cloud recording to `getRecordingHelper()`, and chat messaging to `getChatHelper()`. The seventh, `getCmdChannel()`, serves custom signaling and returns an `IZoomVideoSDKCmdChannel*`, a type whose name has no "Helper" suffix.

Eight more feature accessors appear in the same declaration. Two concern live streams: `getLiveStreamHelper()` and `getIncomingLiveStreamHelper()`. The others are `getPhoneHelper()`, `getLiveTranscriptionHelper()`, `getCRCHelper()`, `getWhiteboardHelper()`, `getSubSessionHelper()` and `getRealTimeMediaStreamsHelper()`. That last method spells out its feature in full, yet its return type abbreviates it as `IZoomVideoSDKRTMSHelper*`.

The settings group has five members. Three of them pair with a media type: `getAudioSettingHelper()`, `getVideoSettingHelper()` and `getShareSettingHelper()`. A fourth is `getNetworkConnectionHelper()`. The fifth departs from the lowercase `get` prefix that the others use:

```cpp
virtual IZoomVideoSDKTestAudioDeviceHelper* GetAudioDeviceTestHelper() = 0;
virtual IZoomVideoSDKNetworkConnectionHelper* getNetworkConnectionHelper() = 0;
```

`GetAudioDeviceTestHelper()` begins with a capital G, and its return type, `IZoomVideoSDKTestAudioDeviceHelper*`, places the word "Test" before "AudioDevice" rather than after it.